The subagent-starting tool is the tool that a Claude Fable 5.1 lead agent calls to hand a task to a helper agent. For non-blocking delegation in a coding agent, this tool should return immediately. It should not hold the call open until the subagent has finished. Returning right away gives control back to the lead, which can then move on to other work while the subagent runs. The subagent's result arrives separately, in a later `user` message.